The chief operating officer of a growing company wants one concrete case that puts a dollar figure on automating support tickets, along with evidence that customers did not wait longer as a result. Thrasio, a customer of the support operations platform Assembled, provides one. According to Anthropic's case study of Assembled, Thrasio automated over 50% of its support tickets with Assembled Assist, the AI agent and copilot that relies on Claude. The case study says this led to nearly $2m in cost savings and a 50% decrease in full resolution time. These figures describe Thrasio specifically, as reported in the case study, so the officer can cite them as one named customer's result covering automation share, cost and resolution time.